# Recipe: find idle threads that still occupy a slot

**Goal.** Spot finished work that is using up capacity in a Claude Managed Agents multiagent session (beta, header `managed-agents-2026-04-01`), using the Python SDK. A session thread is where one agent works, and a child thread is any thread other than the primary one.

**Why it matters.** Only 25 child threads may exist in a session at once, and going idle does not release a place; archiving does. Sessions approach the ceiling quickly when the primary thread's agent calls many copies of one subagent, because each copy gets another thread under the same `agent`.

**Step 1: print the threads.**

```python
for thread in client.beta.sessions.threads.list(session.id):
    agent = thread.agent
    label = agent.type if agent.type == "advisor" else agent.name
    print(f"[{label}] {thread.status}")
```

Advisor threads are labeled by their type, and the rest by agent name. Repeated names can be copies of one subagent.

**Step 2: set aside the exempt threads.** Three kinds never count toward the 25:

- The primary thread, which is in the full list and has `parent_thread_id` equal to `None` (`null` in the API).
- Advisor consultation threads.
- Threads that belong to a workflow run.

**Step 3: narrow by status.** An unfiltered request returns threads in any status. Adding `?statuses[]=idle` to the list request keeps only idle ones. The parameter repeats for several values, as in `?statuses[]=running&statuses[]=idle`.

**Step 4: archive completed work.** For an idle, non-exempt thread whose job is done:

```python
archived = client.beta.sessions.threads.archive(thread.id, session_id=session.id)
```